**I'm building an MCP host. Will the Filesystems Working Group tell me how to mount resources in my sandbox, or who is allowed to write which files?**

Neither is in its scope. The MCP Filesystems Working Group standardizes the wire format between client and server. Host-side sandbox and local-disk semantics are excluded, and how your host materializes resources into a filesystem for the model remains a decision for the host. Authorization policy for filesystem operations is also out of scope, with one exception: the group will state where the existing MCP authorization specification applies.